A package publish command fails in a Claude Cowork task where the registries `registry.npmjs.org`, `registry.yarnpkg.com` and `crates.io` are download-only. It receives this message:

```text
Package registries are download-only inside Cowork: publishing, unpublishing and account changes are blocked. Run those commands in a terminal on your own computer.
```

npm doesn't display the full text and shows just `403 Package registry is download-only`. The block doesn't apply under **Any website** or **All domains**, or with an organization's own model provider.